**Doesn't Anthropic gzip Inference hooks requests? I expected a 30 MiB upload to arrive smaller than 30 MiB.**

No, Inference hooks requests aren't compressed, and a file frame that carries content comes out larger than the file. The file travels as base64 inside the frame, which is about a third bigger than the upload itself. At the default file size limit of 30 MiB, a frame can reach about 40 MiB.

This applies when an Owner has turned on **Send file content** for file checks, the beta feature that sends uploads to your AI security server in Claude Enterprise organizations. A file frame without content is small. Whatever its kind, no frame goes above 64 MiB.